A status field reading `enabled` convinced the developer of a podcast show-notes generator that the job was finished. The app runs Claude on Amazon Bedrock, Anthropic's enterprise safeguards appeared to be on, and he moved the ticket to done without touching any storage settings.

The ticket needs reopening. Enterprise Frontier Safeguards (EFS), in beta on Amazon Bedrock, becomes live only when the organization connects an Amazon S3 bucket of its own. Bedrock can show `enabled` before that point. In the meantime, Bedrock keeps copies of prompts and responses in storage managed by AWS, and that arrangement does not count as EFS.

He should connect the company's bucket by following AWS's setup guide: https://docs.aws.amazon.com/bedrock/latest/userguide/anthropic-efs-enterprise-data-controls.html. For Claude Opus 5.6, no bucket is needed if AWS confirms that zero data retention is on for that model; for other models, he must ask AWS first.